# Commit log: five commits that moved a Python agent to Claude Mythos 5.2

A team with confirmed access to Claude Mythos 5.2, which is limited to organizations verified through Anthropic's verification programs, split its Messages API migration from Claude Mythos 5 into five commits.

**1. Swap the model ID**

```python
model = "claude-mythos-5"  # Before
model = "claude-mythos-5-2"  # After
```

**2. Repoint the advisor.** The agent uses the advisor tool (beta), where the model running the task, the executor, is paired with a second model. A Claude Mythos 5.2 executor needs an advisor whose `model` is `claude-mythos-5-2` or `claude-fable-5-2`, the ID of Claude Fable 5.2. The team chose the first.

**3. Stop forcing the reporting tool**

```python
tool_choice = {"type": "any"}   # Before
tool_choice = {"type": "auto"}  # After
```

Claude Mythos 5.2 rejects `any` and `tool` with a 400 error. The commit adds an explicit instruction to call the tool and marks it `strict: true`. JSON outputs were the alternative. A code comment warns that an organization with customer-managed encryption keys gets neither strict tool use nor JSON outputs on Claude Mythos 5.2, and must keep `auto` and the instruction while validating tool input in code.

**4. Make history append-only.** The agent assembles its own `messages` array, and edits to earlier turns invalidate later thinking blocks. The team ran the edited-turns test against `claude-mythos-5-2` and removed the cause of each `prefix_binding_mismatch` entry. New turns are now only appended, which also keeps the prompt cache warm.

**5. Measure again.** The effort sweep, a comparison of results across effort levels, was re-run on Claude Mythos 5.2, and new cost and latency baselines were recorded. The system prompt and skills written for earlier models went through review.